**Q: I'm looking through the Corporate Counsel plugin in Anthropic's claude-for-legal repository and found a skill called `matter-workspace`. What is it for?**

The `matter-workspace` skill in the corporate-legal plugin manages matter workspaces. A matter workspace keeps the context of one client or engagement separate from every other. The skill is aimed at private practitioners who serve multiple clients, whether they work solo, in a small firm or in a large firm, and it describes itself as a "thin file-management layer." Its job is to create, list, switch, close or detach the active matter. The plugin's substantive skills read it whenever they need to know which matter they are working in.